**Q: Can the first message that an `anthropic_beta_deployment` sends to its agent include a picture, or is it text only?**

Pictures are supported. A deployment in the Anthropic Terraform provider (public beta) sends its `initial_events` to each session immediately after creation, and a `user_message` event carries a list of content blocks. One of the block types is `image`, found at `initial_events.user_message.content.image`. That block has one attribute, the optional `source`, which says where the image data comes from. The schema gives `source` three forms: `base64` for inline encoded data, `file` for a file uploaded earlier, and `url` for an image to fetch.

```terraform
user_message = {
  content = [
    {
      image = { source = { url = { url = var.image_url } } }
    },
  ]
}
```